**Q: Same 1,200-token prompt, `cache_control` set both times. Claude Mythos 5.1 caches it, Claude Mythos Preview doesn't. Bug?**

A: Expected behavior. Claude Mythos Preview has a minimum cacheable prompt length of 2,048 tokens, so 1,200 tokens falls short and the API processes the request uncached without returning an error. Claude Mythos 5.2, 5.1 and 5 have a 512-token minimum, as do Claude Fable 5.2, 5.1 and 5, and your prompt qualifies on all six.

The minimums hold wherever these models are available on the Claude API, Claude Platform on AWS, Claude Models on Google Cloud (Google managed) and Claude in Microsoft Foundry. To get caching on Claude Mythos Preview, the prompt has to reach at least 2,048 tokens.